**What differs and what is shared across three social studies worksheets**

Anthropic's `k12-lesson-differentiation` skill produces one student worksheet for each of three tiers: Below, At and Above. Its social studies reference sets a different entry point into historical and civic sources for each tier, and requires several features on all three worksheets.

**Different by tier: source complexity**

| | Below | At | Above |
|---|---|---|---|
| Entry point | Concrete / Visual | Representational / Textual | Abstract / Argumentative |
| Material | Photograph, map, artifact or heavily annotated short excerpt | Leveled text or lightly annotated primary source | Full primary source(s) or complex secondary text |
| Number of sources | 1 | 1–2 | 2–3 |
| Task support or form | Scaffolded analysis frame | Structured questions | Open synthesis or argument task |

**Shared by every tier**

Word banks appear on all tiers by default under rule R8 (UDL) and are not to be restricted to Below. They supply discipline-specific vocabulary and are not a way of choosing the argument or answer.

The anchor activity is a standard-aligned task for early finishers. An additional source to analyze, a "so what?" extension question and a connection to a current event are given as examples, and busywork does not qualify. It is written in student-facing language in `shared.anchor_activity` and printed on every worksheet. An anchor activity that exists only as a description in the teacher plan is a failure.

Each worksheet also ends with one open-ended or reflective prompt, such as "What questions does this source raise for you?" No tier may omit it. The prompt is stored as `shared.reflect_prompt` and named in each tier's **Worksheet tasks** line in the teacher plan, because a printed task that the plan never mentions counts as a failure.